The Terraform for a car-wash membership assistant already defines a workspace and a machine account, but nothing ties one to the other. The developer needs to make the account a member with developer-level rights.

In the Anthropic Terraform provider for the Claude API, the resource for this is `anthropic_workspace_service_account`. It takes the workspace's ID, the service account's ID, and the role that the account holds in that workspace:

```hcl
resource "anthropic_workspace" "research" {
  name = "research"
}

resource "anthropic_service_account" "ci" {
  name = "research-ci"
}

resource "anthropic_workspace_service_account" "ci" {
  workspace_id       = anthropic_workspace.research.id
  service_account_id = anthropic_service_account.ci.id
  workspace_role     = "workspace_developer"
}
```

The membership matters because a service account is just an identity. Its abilities come from workspace memberships like this one and from the federation rules that target it.